Continuing a conversation after streaming Claude's thinking summary takes more than the text that was printed. The final message should be assembled with the helper that the SDK provides, so that the last part of the streamed thinking block is retained. That last part, which the Claude API sends at the end of the block, is the signature.